An organization in TRES Finance can have one default costing method plus overrides that apply only between certain dates. To see both at once, Claude, following the tres-cost-basis skill from the TRES Finance Claude Code plugin, reads `defaultStrategy` for the default and `strategyPeriods` for the overrides. Every override lists its `strategy` along with the `startDate` and `endDate` that bound it. Both fields come back under `response` from one GraphQL query, `getCostBasisStrategyByDate`.

```graphql
getCostBasisStrategyByDate {
  response {
    strategyPeriods { startDate endDate strategy }
    defaultStrategy
  }
}
```